After Claude Code edited a controller in PhpStorm, Oleg noticed red underlines that the assistant never mentioned. He started retyping the IDE's error messages into the prompt one by one.

Diagnostic sharing, a feature of the Claude Code plugin for JetBrains IDEs, makes the retyping avoidable. Diagnostics are the results of the IDE's inspections, such as lint and syntax errors, and Claude reads them by calling a tool named `getDiagnostics`. There is a limit that accounts for Oleg's experience: Claude Code doesn't request diagnostics from the plugin on its own after edits, so finishing an edit doesn't bring the IDE's errors into the conversation. They arrive when Claude calls the tool. With Claude Code connected to PhpStorm, Oleg can ask, "Check the IDE's diagnostics with `getDiagnostics` and fix the errors in this controller."